**Which permission mode a TypeScript Agent SDK session starts in**

A session created by `query()` in the TypeScript Agent SDK begins in the `default` permission mode under two conditions together: the options name no mode, and nothing else supplies one. A `permissions.defaultMode` setting is one example of something else that can supply it. To state the mode in code, pass a `PermissionMode` value in the option `permissionMode`.

```typescript
import { query } from "@anthropic-ai/claude-agent-sdk";

for await (const message of query({
  prompt: "Hello",
  options: { permissionMode: "default" },
})) {
  console.log(message);
}
```